An agent joining a Zoom CoBrowse SDK session needs a customer session that is still active and unexpired, along with the most recent PIN that the `pincode_updated` event has emitted. Another step is to start a new customer session and have the agent type in its fresh PIN. The cobrowse-sdk troubleshooting guide in the Zoom plugin for Claude lists these steps among its fixes for error `30308`, the pincode-not-found error on the Zoom-hosted agent desk.